**Sending a prepared image-plus-text message**

Once a Python list contains a user message with an image block and a text instruction, one call delivers it to Claude and returns the response. The Claude Cookbook's transcription recipe names that list `message_list`, chooses `claude-opus-5-5` as the model (stored there as `MODEL_NAME`), and sets `max_tokens` to 2048.

```python
from anthropic import Anthropic

client = Anthropic()
response = client.messages.create(
    model="claude-opus-5-5",
    max_tokens=2048,
    messages=message_list,
)
```

The method doing the work is `client.messages.create` from the Anthropic Python SDK.